`updated_at` on an organization-owned plugin keeps its value when one of the plugin's installation settings is removed through the Claude Enterprise Plugins API. An installation setting is the organization-wide or per-group value that controls who can use the plugin. A successful `DELETE /v1/organizations/plugins/{plugin_id}/installation_settings/{target}` leaves that timestamp untouched. The removal is still recorded, but the record is on the Activity Feed and not in the plugin's timestamp.